A museum's exhibit-caption tool is moving from Ruby to C#. In the Ruby version, a run in which Claude declined and every backup model failed ended with the declined message. The C# version ends with an error, and the developer suspects a bug.

The two SDKs' beta refusal fallback middleware differ here by design. When a non-streaming retry returns an error, both move on to the next entry in the fallback list, but they finish differently.

Ruby's `Anthropic::BetaRefusalFallbackMiddleware` returns the refusal if the last entry fails. C#'s `BetaRefusalFallbackHandler` raises the last entry's error. C# also has an intermediate step: after a 400 error, a retry that had both a credit token and entry fields other than `model` is first sent once more without the token.

The C# port therefore needs to catch that final error.